Before code can administer a company's Claude organization, it needs a credential meant for management work. The need is the same whether the company builds with the Claude API in a Claude Console organization or gives staff Claude apps through a Claude Enterprise organization. In both cases, the credentials a program uses for this are called Admin API keys and tokens, and obtaining one comes before calling any of the management APIs.